Before moving a tour-bus narration writer from Microsoft Foundry (hosted on Anthropic) to Microsoft Foundry (hosted on Azure), a developer audits which configured models will survive. The product changes tone and route notes while a script is in progress by adding operator instructions late in the chat.

It relies on mid-conversation system messages, which are `{"role": "system"}` messages appended to `messages` in the Messages API. The two Foundry hosting options have different model lists for this feature. Seven models on the Anthropic-hosted list are missing from the Azure-hosted one: Claude Fable 5.2, Claude Fable 5.1, Claude Fable 5, Claude Mythos 5.2, Claude Mythos 5.1, Claude Mythos 5 and Claude Opus 5.6.

Any configuration using one of those seven needs a replacement from the six shared models: Claude Opus 5.5, 5 or 4.8, Claude Sonnet 5.6 or 5.5, or Claude Haiku 5.5.